A clinic administrator has a list of twelve worries about an office relocation, and every colleague calls their own worry the most urgent. She needs a consistent way to decide which ones deserve the top label. The risk-assessment skill in Anthropic's Operations plugin settles this with a risk assessment matrix, a 3×3 grid. One axis is likelihood, rated High, Medium or Low. The other is impact, rated Low, Medium or High. Each of the nine cells gives a risk level of Critical, High, Medium or Low.

To use it, she rates each worry once for likelihood and once for impact, then reads the level where the two meet. Only one cell is Critical: high likelihood combined with high impact. A worry with high impact but medium likelihood comes out High, and one with high impact but low likelihood comes out Medium.